A data engineer's Claude Code mod sets a one-off reminder for 3:00 and an hourly check of a pipeline. He stops a running turn at 2:55 with Esc and walks away. At 3:00 nothing happens, and he wonders whether he must write code to reschedule both jobs.

He doesn't. In Claude Code v2.1.304 or later, a job that a mod scheduled with a tool such as CronCreate starts no turn if it comes due after the user interrupts a turn and before the user's next input, such as a message at the prompt.

The two kinds of job differ in what follows. A one-time job, like his reminder, runs after that input arrives. A recurring job, like the hourly check, loses the run that came due during the pause but keeps its schedule. In both cases the mod needs no retry logic.